A bare `ant apply`, run with no arguments, is how the agent in the Slack × Claude Managed Agents quickstart (anthropics/claude-quickstarts) gets updated.

```bash
ant apply
```

It reconciles every file tracked by the lockfile, `claude-lock.json`, and publishes a new version of the same agent. The user first edits the agent file, `agents/slack-assistant.md`, to change the model, the prompt or the tools.